Sometimes you want Claude Code to take in a big text file in a single read instead of paging through it with `offset` and `limit`. Say so in your prompt by asking for the entire file. On Claude Code v2.1.296 or later, and as long as the context window has enough space, Claude can then exceed the Read tool's default limits by setting `allow_large: true`.